**Q: If my app runs inside Zoom, authorizing a user means kicking them out to a browser redirect, doesn't it?**

No. The Zoom Apps SDK (`@zoom/appssdk`) handles authorization through In-Client OAuth with PKCE, and that flow needs no browser redirect. This is how the zoom-apps-sdk skill, in the partner-built Zoom plugin of Anthropic's knowledge-work-plugins repository, describes the SDK's Authorization feature. Your app still needs OAuth credentials, a Client ID and Secret with Zoom Apps scopes, which the skill lists as a prerequisite. The skill links to an In-Client OAuth example at `examples/in-client-oauth.md` and to an OAuth reference for Zoom Apps at `references/oauth.md`.